**`push.default` and Claude's `git push` in Claude Code**

`push.default` is the git setting that decides where a plain `git push` sends a branch. Claude Code 2.1.361, released January 6, 2027, changed Claude's `git push` to use `push.default=simple` whenever the user's own value is `upstream`. The change keeps a branch that tracks `main` from being pushed to `main` by accident. A user who does want Claude to update `main` asks for that branch by name.